Keeping an API key safe, choosing a suitable cap on generated tokens (chunks of text), writing logic for each reason Claude might stop generating, and locating the stage where a bug arises are four practical tasks in building an application on Claude. Each becomes easier with knowledge of how a request moves from the app to the server, to the Anthropic API, through model processing, and back. That path is the request lifecycle, and familiarity with its terminology and overall process matters more than memorizing every detail.